The head of developer productivity at a healthcare scheduling company has rolled out an AI coding tool before and watched only a handful of enthusiasts keep using it. He is looking for a company where most engineers took one up and used it daily.

CircleCI's experience with Claude Code fits that description. According to the CircleCI case study on claude.com, 90% of CircleCI's engineering team used Claude Code, and daily usage jumped 9x since structured adoption began. The case study described Claude Code as the daily driver for CircleCI's engineering team. This internal use went beyond Chunk, the autonomous maintenance agent that CircleCI built with Claude. The two numbers measure different things: 90% is the share of engineers engaged, and 9x is the growth in daily usage.